Every month, a parish newsletter editor repeats the same sequence of steps on each new issue in Affinity. He has two wishes: to stop doing the steps by hand, and to avoid explaining them from scratch next month.

The Affinity MCP server, which connects Claude to the Affinity by Canva desktop app, is aimed at both. According to its Claude marketplace listing, the server saves time in two ways. It can automate repetitive tasks, and it can create entirely new Affinity tools and workflows. The listing adds that these can be saved and reused when they are needed.

For the editor, reuse is the important part. A favourite workflow can be kept as a reusable script in Affinity's Scripting panel, so the routine built for one issue is still there for the next.